# Severity Calibration in the diligence-issue-extraction Skill

The diligence-issue-extraction skill belongs to the corporate-legal plugin in Anthropic's claude-for-legal repository. It reads documents from an M&A virtual data room (VDR) and writes up the issues in the house memo format. Every finding carries a severity level under the house scheme. When that scheme is red/yellow/green, the skill calibrates the three levels this way.

**Red** marks a finding that affects the value or structure of the deal. The examples given are a change of control that requires a major customer's consent, undisclosed material litigation, and a gap in IP ownership.

**Yellow** marks an issue that needs attention but can be solved. A consent that is required but likely obtainable falls here, as do open source requiring remediation and employment classification risk.

**Green** marks an item noted for the file. It is consistent with the reps (the representations in the deal's reps and warranties), and no action is needed beyond the rep.

Severity also affects timing. For a large category, such as one holding 300 contracts, the skill tells Claude to work in batches and update the running issues list after each one. Any red finding is to be flagged immediately. Claude is told not to wait until the whole category is finished before surfacing an issue that affects the deal.

The skill sets limits on its own judgment. It applies the materiality threshold, but it does not make the materiality call on close cases, where a human decides the borderline. It also does not negotiate reps and warranties. Its part is to produce the findings that inform them.